**Q: If declines jump at just one payment processor, that's probably their problem and not ours. Is that how the oncall-kit card-declines example reads it?**

Yes, as a rough guide. In the fictional card-declines triage reference in anthropics/oncall-kit, the first check is called Scope. It has the responder use `metrics` to break the decline rate down by processor, by card network and by region, and ask whether one slice or all of them moved. The shorthand it gives is "one processor ≈ upstream; all ≈ us". A spike confined to a single processor points approximately to an upstream problem, while a spike across every slice points to the shop's own systems. The "≈" marks an approximation, and three more checks follow.